A tutoring app assembles its own `messages` array for the Claude API, and it deletes old homework exchanges to keep conversations short. Its developer plans to move from Claude Fable 5.1 to Claude Fable 5.2 and wonders whether the trimming is safe.

He should run the prefix check test from the Claude Fable 5.2 migration guide, which applies to code that builds `messages` itself. The prefix check tests whether anything before a thinking block has changed since the model produced it, covering the `system` prompt, the `tools`, and every earlier message. On Claude Fable 5.2, a failing request gets a 400 error saying `The block is bound to a different conversation`.

His code is unaffected only if it keeps `system` and `tools` constant, only adds to `messages`, and returns each assistant turn exactly as received. Removing earlier messages breaks the second condition.